Terminating TLS at an intermediary, before an event reaches the code that verifies it, is allowed for MCP webhook deliveries. The reason is that authenticity comes from an HMAC computed over the raw request body and the timestamp, which does not depend on TLS running from end to end. The MCP Events extension (SEP-3415, created 2026-10-05, status Final) still makes `https` mandatory for the callback address that the client registers in `delivery.url`.